**Setup checklist: a Prometheus stack for Claude Code, from clone to first rate query**

This checklist draws on "A quickstart to measuring the return on your Claude Code investment", Kashyap Coimbatore Murali's guide in the GitHub repository anthropics/claude-code-monitoring-guide. The guide builds Claude Code observability on OpenTelemetry metrics and runs from Prometheus configuration through automated reporting, so that engineering leaders can base AI tooling investment decisions on data.

☐ **Configuration files fetched.** The guide takes them from a separate repository:

```bash
git clone https://github.com/katchu11/claude-code-guide
```

☐ **Stack started.** One Docker Compose command brings it up:

```bash
docker-compose up -d
```

☐ **Endpoint chosen.** Claude Code sends its metrics to the address in `OTEL_EXPORTER_OTLP_ENDPOINT`. For local development the guide gives `http://localhost:4317`. A Kubernetes deployment uses `http://otel-collector.monitoring.svc.cluster.local:4317`, and on AWS the value is the team's Application Load Balancer endpoint. Two outside services also appear on the list: DataDog at `https://otlp.datadoghq.com` and Honeycomb at `https://api.honeycomb.io:443`.

☐ **Enough data collected.** The rate query below works only when multiple data points exist.

☐ **Consumption rate checked.** This PromQL query, run in Prometheus, shows how quickly Claude Code is consuming tokens over time:

```promql
rate(claude_code_token_usage_tokens_total[5m])
```

The guide's sample result listed 2.5 for input tokens, 6.2 for output tokens and 261.5 for cacheRead tokens.